**Do I have to pick a cache lifetime myself when calling Claude from Go?**

*I assumed I'd need to pass some duration value to turn on prompt caching for my long system prompt, but the helper I found takes no arguments. Am I using the wrong one?*

You have the right one. In the Claude Go SDK, `anthropic.NewCacheControlEphemeralParam()` is called with no arguments and gives the default TTL (time to live, meaning how long the cache entry lasts), which is 5 minutes. Attach it to the system text block in your `MessageNewParams`:

```go
System: []anthropic.TextBlockParam{{
    Text:         longSystemPrompt,
    CacheControl: anthropic.NewCacheControlEphemeralParam(),
}},
```

A TTL only needs stating when you want the 1-hour option instead of that default.